Amara, a freelance web developer, has an empty project folder and a client who wants an MCP server that only logged-in users can call. She needs to know what to install and how to start it.

The MCP TypeScript SDK covers this, following the OAuth-protected example server for protocol version 2026-07-28. She installs the SDK packages together with Express, the `jose` JWT library and Zod 4, then adds the development tools:

```bash
npm install @modelcontextprotocol/server@^2.3.0 @modelcontextprotocol/express@^2.0.2 \
  @modelcontextprotocol/node express jose zod@4
npm install --save-dev tsx @types/express
```

Next she sets `"type": "module"` in `package.json` and writes the server code in `server.ts`. It runs with:

```bash
npx tsx server.ts
```

Before running it, she has to point the example at her client's authorization server, because it fetches that server's metadata at startup and exits if it can't be reached.